**A cleanup step that does more harm than good**

A genealogy assistant holds long conversations on claude-opus-5-6 with thinking enabled. Its developer wrote a sanitizer that runs whenever a conversation moves to a different model. It walks the history and deletes every block that looks specific to the first model.

That sanitizer has to be skipped on one path: the retry after a refusal. Fallback credit (beta) lets the app resend a refused request to a fallback model along with the token from `stop_details.fallback_credit_token`, and `messages` is among the fields that must match the refused request.

On that retry, the `thinking`, `redacted_thinking` and `connector_text` blocks from earlier turns stay where they are. The Claude API handles all three types itself, so the app has no conversion work to do. A history with those blocks removed differs from the original, and a differing message is reported with the reason `body_mismatch`.